**One helper script for many MCP servers**

Sofia maintains six copies of the same helper script, one per MCP server, differing only in a hard-coded value. She'd like a single script that is told which server is calling.

Claude Desktop v3.6556.1 (2026-10-22) gave entries in the managed `managedMcpServers` key two ways to do that. An entry can list arguments for its helper script: `headersHelperArgs` on remote and web search entries, `envHelperArgs` on local entries. The entry's helpers, `oauth.clientSecretHelper` included, also receive the entry's `name` in `CLAUDE_CODE_MCP_SERVER_NAME`, so the script can branch on that variable.

Before deleting the copies, she checks which versions her devices run. Releases earlier than v3.6556.1 ignore the lists and run the helper with no arguments, which a merged script that expects them would have to handle.